Marta teaches an evening coding class. Her students are setting up Anthropic's road trip planner quickstart, and she wants a bad park or weather key caught early.

The setup walkthrough has each person test both vendor keys with curl from their own machine before involving the sandbox:

```bash
set -a; . ./.env; set +a
curl -sS "https://developer.nps.gov/api/v1/alerts?parkCode=acad&limit=1" -H "X-Api-Key: $NATIONAL_PARK_SERVICE_API_KEY" | head -c 300
curl -sS -X POST "https://api.windy.com/api/point-forecast/v2" \
  -H "Content-Type: application/json" \
  -d '{"lat":44.35,"lon":-68.21,"model":"gfs","parameters":["temp"],"levels":["surface"],"key":"'"$WINDY_API_KEY"'"}' | head -c 300
```

The first call is a GET that carries the National Park Service key in an `X-Api-Key` header. The second is a POST with the Windy key in the JSON body's `key` field. Both should return JSON. If a student sees a 403 at this stage, Marta can say it is a key problem, not a quickstart problem.